**Does our BAA cover patient data in an Enterprise Frontier Safeguards workspace?**

*We signed a Business Associate Agreement with Anthropic, so I figured any workspace can take protected health information, including one with Enterprise Frontier Safeguards on Claude Models on Google Cloud (Anthropic managed). Correct?*

That's mistaken. Enterprise Frontier Safeguards (EFS), which is in beta, isn't among the HIPAA-eligible services, and your Business Associate Agreement (BAA) doesn't extend to it. Keep protected health information (PHI) out of every workspace where EFS is on.

Workloads that handle PHI should go in a separate organization that has HIPAA readiness turned on. A second workspace in the same organization won't do, because an organization with HIPAA readiness enabled can't get EFS. Access to EFS also depends on Anthropic having a record that the organization doesn't process PHI.